Transcripts of Claude sessions that take place inside Excel, PowerPoint, Word, or Outlook can be obtained through an API. These sessions belong to Claude for Microsoft 365, and the interface that serves their transcripts is the Compliance API, specifically its local session endpoints. Anthropic announced in the Claude changelog that those endpoints had reached general availability for sessions in all four of these Microsoft 365 applications.